**Q: I'm writing a cleanup job for our Claude Enterprise org. The plan is to delete every plugin our pipeline didn't create. I assume the API only touches org-owned plugins anyway, so people's own plugins are safe?**

They are not safe. The Plugins API's Delete Plugin endpoint, `DELETE /v1/organizations/plugins/{plugin_id}`, can delete a Plugin owned by the organization or one owned by a member, and that includes a member who has since left the organization.

Your rule needs rethinking too. Do not delete a Plugin only because your pipeline did not create it, since a member or an administrator might have added it in claude.ai. Deletion is permanent and removes every version, so a job built on "unknown to my pipeline" could destroy Plugins that colleagues added on purpose.